# Changing a service account's role in a workspace with the Claude API

The Claude API has an endpoint named Update Service Account Workspace Member. Its job is to change the role that a service account holds in one workspace. The method is POST, and the path is:

```
POST /v1/organizations/workspaces/{workspace_id}/service_accounts/{service_account_id}
```

Two strings in that path identify the membership being changed. The first, `workspace_id`, is the ID of the workspace. The second, `service_account_id`, is the ID of the service account. The order follows the nesting of the path, with the workspace before the account.

The request body carries the change itself in a parameter called `workspace_role`, whose type is `NoBillingWorkspaceRole`. The value is the new role for the service account in that workspace. It is not added alongside the existing role. It replaces the current one, so an account that was a developer and is sent the user role ends up as a user.

Four values are accepted for `workspace_role`:

| Value |
|---|
| `"workspace_admin"` |
| `"workspace_developer"` |
| `"workspace_restricted_developer"` |
| `"workspace_user"` |

A body that moves a service account to the restricted developer role looks like this:

```json
{
  "workspace_role": "workspace_restricted_developer"
}
```

The call must be authenticated with an OAuth access token that has the `org:admin` scope, because the endpoint does not accept Admin API keys. It updates explicit memberships only, and it does not work on archived workspaces or archived service accounts.